**Q: Could someone explain `external` versus `internal` for `safeguards_storage`? I can't tell where the data ends up in each case.**

A: In the Anthropic Terraform provider's `anthropic_beta_workspace` resource, `inference_data_privacy.safeguards_storage` sets where the data that Anthropic's safeguards systems retain for the Workspace goes.

With `external`, that data goes to the External Storage that `external_storage_id` names, once the attach takes effect, which is some time after the apply. With `internal`, there is no External Storage: the data goes to Anthropic's storage or, on a cloud provider's platform, to that provider's storage.

```terraform
safeguards_storage = {
  external = {
    external_storage_id = anthropic_beta_external_storage.example_beta_external_storage.id
  }
}
```

Setting it needs `efs-2026-10-01` in `betas`. For `external`, Anthropic must first have enabled your organization for External Storage.